A student teacher marks a child wrong for choosing 3 × 4 under a picture of dot groups, and the child argues that the picture fits both orders.

Anthropic's `k12-check-for-understanding` skill tells Claude to prevent this dispute when writing an item. What a picture cannot say, the stem (the question text) must say. "Which expression matches the picture?" is not settled by the figure, because factor order is a convention the picture cannot carry. "Which expression shows the number of groups times the size of each group?" is settled by figure plus stem.

The skill also requires that figures state in words what they show. A figure is described as "4 groups of 3 dots each", not as "dice". The markup for figures is kept in the skill's `references/output.md` file.